Jonas is moving an invoice parser from Claude Haiku 4.5 to Claude Sonnet 5.5. His old trick of ending each request with the opening words of Claude's answer now fails with a 400, and he wonders what remains usable.

That trick is prefill, a partial assistant message, and only the legacy Claude Haiku 4.5 accepts it. Claude Opus 5.5, Claude Fable 5.1 and Claude Haiku 5.5 reject it just as Claude Sonnet 5.5 does. Two other techniques from the Claude Cookbook recipe "Prompting Claude for JSON mode" (March 3, 2024) work on every model: asking for JSON inside XML tags, and using a stop sequence to drop trailing text.

When the output must be guaranteed to match a JSON schema, current Claude models offer structured outputs: Jonas sets `output_config.format` with his schema. The prompting techniques remain useful when he wants free-form reasoning around the JSON.